"Will it only find datasets, or can it also look inside the tables?" A graduate student in public health asks this before adding anything to Claude, because his thesis needs both discovery and analysis of government data. CKAN MCP Server, listed in the Claude marketplace, is an MCP server for interacting with CKAN-based open data portals, and its listing claims four kinds of capability. The first is advanced dataset search with Solr syntax, which covers finding material. The second is DataStore queries for tabular data analysis, which answers his question about tables. The third is organization and group exploration, and the fourth is complete metadata access. All four are stated for portals based on CKAN, so the student's first check is whether the portals he depends on are CKAN-based, as data.gov is among the listing's examples.